**Can I turn off Claude Code's dynamic workflows for a single session without editing any JSON?**

Yes. Set the environment variable `CLAUDE_CODE_DISABLE_WORKFLOWS`, which disables dynamic workflows for one session. While it's set, having `"enableWorkflows": true` in your settings won't bring them back.

Its relationship with the `disableWorkflows` setting, which turns workflows off for everyone a settings file reaches, works in both directions: if either one turns workflows off, the other has no power to restore them. A `disableWorkflows` value of `false` won't cancel the environment variable, and the variable can't re-enable workflows that `disableWorkflows: true` has already switched off.